**Q: I'm new to the Frontify plugin for Claude. I assumed it could show me assets and templates but had no tool for exporting creative. True?**

A: That's mistaken. The tools listed for the Frontify plugin in the Claude marketplace include `frontify_export_creative`, and there is also `frontify_cancel_creative_exports`, named for cancelling such exports. You're right about the display side, where the list has `frontify_display_assets` and `frontify_display_templates`. Retrieval tools on the list include `frontify_get_assets_data` and `frontify_get_brand`, and `frontify_generate_url` is listed as well. Together these seven tool names cover displaying, retrieving and exporting content from Frontify while you work in Claude.